An online furniture shop runs a support bot, and its developer wants every turn of a long chat to reuse what was already processed without hand-marking individual messages.

The bot uses message threads (beta on the Claude Messages API), where the server holds the conversation and each request adds only new messages. A top-level `cache_control` fits here. The API applies it to the last cacheable block in each request's `messages`, so a turn reads the earlier conversation from the cache and writes its own content there. It is a fixed field, so every request of the thread needs the identical value. In Python:

```python
client = anthropic.Anthropic()

first = client.beta.messages.create(
    model="claude-opus-5-6",
    max_tokens=1024,
    cache_control={"type": "ephemeral"},
    system="You are a support agent for a furniture shop.",
    messages=[{"role": "user", "content": "I have a question about my sofa."}],
    thread={"type": "create"},
    betas=["message-threads-2026-08-12"],
)

second = client.beta.messages.create(
    model="claude-opus-5-6",
    max_tokens=1024,
    cache_control={"type": "ephemeral"},
    messages=[{"role": "user", "content": "When will it ship?"}],
    thread={"type": "continue", "previous_message_id": first.id},
    betas=["message-threads-2026-08-12"],
)
```

Nothing is cached until the conversation plus `system` and `tools` reaches the minimum cacheable length.